The Archera connector for Claude, which works with cloud commitments on AWS, Azure and Google Cloud, lists these tools for commitment plans:

```
apply_commitment_plan
copy_commitment_plan
commitment_plan_comparison
commitment_plan_details
commitment_plan_line_items
commitment_plan_recommended
commitment_plan_renewal_commitments
commitment_plan_template_details
commitment_plans_default
commitment_plan_covered_resources
commitment_plan_covered_resources_attributes
commitment_plan_covered_resources_summary
```

Nine of the twelve names begin with `commitment_plan_`. One, `commitment_plans_default`, uses the plural form, and the remaining two begin with a verb, either `apply` or `copy`.